# Lab: issue a single-organization Compliance Access Key

**Goal.** Produce a Claude Compliance API key that can access one organization of a Claude Enterprise tenant and no other, then load it into a shell.

**Who can do this.** The organization's primary owner or an organization owner, signed in to claude.ai.

**Task 1: find the page.** Open **Organization settings**, choose **API** (claude.ai/admin-settings/api-access), and locate the **Keys** section.

*Checkpoint.* If no **API** page appears, stop. There are two possible causes: your role cannot create Compliance Access Keys, or the Compliance API has not been enabled for the organization. The same two causes explain compliance scopes being unavailable in Task 2.

**Task 2: define the key.** Click **Create key** and give it a name. Select at least one scope, and no more than the integration needs:

| Scope | Short description |
| --- | --- |
| `read:compliance_activities` | Activity Feed |
| `read:compliance_user_data` | Reading user content, users, and group members |
| `delete:compliance_user_data` | Deleting chats, files, projects, and code artifacts |
| `read:compliance_org_data` | Organization metadata, effective settings, Security posture |

Click **Create**.

**Task 3: capture the secret.** A value beginning with `sk-ant-api01-` is displayed. The full secret appears this one time, so copy it into your secrets manager before leaving the screen.

**Task 4: prepare the shell.** The Compliance API shell samples read this variable:

```bash
export ANTHROPIC_COMPLIANCE_ACCESS_KEY=sk-ant-api01-...
```